Keeping secrets out of a reusable agent definition is why Claude Managed Agents (beta) takes no authentication tokens when an agent declares its Model Context Protocol (MCP) servers. Each session brings its own credentials at creation time instead. The credentials live in a vault, a collection registered one time and referenced by ID, and the session names its vaults through `vault_ids` (Go: `VaultIDs`; C#: `VaultIds`; PHP: `vaultIDs`; Java: `vaultIds`).